**Q: Claude Code's Bedrock setup wizard keeps timing out waiting for AWS. I assume the fix is to crank the timeout way up?**

Only in one case. Raise the limit when a credential helper in your AWS profile legitimately needs more than the default 60 seconds to prompt you. The variable is `CLAUDE_CODE_AWS_CHAIN_RESOLVE_TIMEOUT_MS`, and its value is in milliseconds, so a two-minute limit looks like this:

```bash
export CLAUDE_CODE_AWS_CHAIN_RESOLVE_TIMEOUT_MS=120000
```

Otherwise, look for the cause of the stall. Two are common: a network or proxy that stalls requests to AWS, including the SSO token refresh, and a credential helper still waiting for input that you can't see. Leave the limit alone unless the helper really needs the extra time.